**`forceLoginOrgUUID` and Sign in with Claude Console**

`forceLoginOrgUUID` is the managed-profile key that limits standard Claude Desktop sign-in to an organization, and it has an exception. If the managed profile selects the Claude API, the key on its own doesn't limit the **Sign in with Claude Console** option. An administrator whose profile selects the Claude API should treat limiting Claude Console sign-in to their organizations as a separate task from setting this key.